A request arrives for 50,000 units of a part that the plant has only ever made 500 at a time, and the operations director wants to know how far the resulting price can be trusted. The quote-build skill in the Claude for Manufacturing plugin addresses this case directly. Where a customer asks for a quantity far outside anything the plant has run, Claude is told to flag the extrapolation explicitly. In the skill's words, a price at 50,000 derived from experience at 500 is "an extrapolation, not a quote, and saying so protects everyone." With that flag in place, the director can tell that the figure reaches well beyond the plant's own production experience before anyone relies on it.